**Less memory per JSON request, and a new body type, in Anthropic C# SDK 13.10.0**

To reduce the memory allocated for each JSON request, the Anthropic C# SDK changed how it wraps the request body on 2026-11-17, in release 13.10.0. This particular change left the bytes and headers identical, so it shows up in custom HTTP handlers that look at the body's type. A handler written to expect `StringContent` no longer gets that type, because the body arrives as `ByteArrayContent`.